Staff at a board-game café flip through past rule-explanation chats on a tablet. To make the back arrow work, the developer pushes every page marker onto a stack in the browser, and a refresh wipes the stack.

That stack is unnecessary with Claude Managed Agents (beta), where each chat is a session. A response from `GET /v1/sessions` includes `prev_page`, a cursor that points one page back. There is no separate parameter for going backward: `prev_page` is sent as `page`, just as `next_page` is when moving forward. On the first page `prev_page` is `null` (`None` in Python), which tells the tablet to grey out the arrow. With `current_page` holding the page on screen, the Python SDK call is:

```python
if current_page.prev_page is not None:
    current_page = client.beta.sessions.list(
        limit=1, agent_id=agent.id, page=current_page.prev_page
    )
```